`retry-after` is a header on the `429` response that Claude Managed Agents (beta) returns when a rate limit is exceeded. Its value is the number of seconds to wait before retrying. The body uses the standard error envelope with `rate_limit_error` as the inner type:

```json
{
  "type": "error",
  "error": {
    "type": "rate_limit_error",
    "message": "Description of what went wrong"
  },
  "request_id": "req_011CRv1W3XQ8XpFikNYG7RnE"
}
```

The Anthropic SDK reads the header and retries automatically.